A bioinformatician at a small biotech company maintains the team's analysis environment. It has not been touched for a while, and he is deciding whether to refresh scvi-tools alone or the packages around it as well.

Both commands appear in the scvi-tools environment setup reference of the bio-research plugin (repository anthropics/knowledge-work-plugins). To move scvi-tools to its latest version:

```bash
pip install --upgrade scvi-tools
```

To upgrade it together with its dependencies scanpy, anndata and torch:

```bash
pip install --upgrade scvi-tools scanpy anndata torch
```

The second command matters when the surrounding packages are also old, since the reference sets minimum versions for each: scvi-tools 1.0.0, scanpy 1.9.0, anndata 0.9.0 and torch 2.0.0. His scanpy and anndata fall below those minimums, so he runs the longer command.